# How to import an existing service account membership into Terraform

When a service account already belongs to an Anthropic workspace, that membership can be brought under Terraform with the `anthropic_workspace_service_account` resource. This resource is part of the Anthropic Terraform provider, which is public beta software, and its job is to manage a service account's place and role in a workspace as code.

**1. Install the provider from its official address.** A configuration that uses `source = "anthropics/anthropic"` gets the provider from the Terraform Registry when you run `terraform init`. That is the only official address. A provider runs with access to your Anthropic credentials, and one installed from any other address could read them.

**2. Build the import ID.** It has two parts joined by a slash, with the workspace ID first and the service account ID second.

**3. Run the import command**, replacing the two placeholders with real IDs:

```shell
terraform import anthropic_workspace_service_account.example_workspace_service_account '<workspace_id>/<service_account_id>'
```

**4. Read the attributes that the resource reports.** Three of them are read-only: `id`, a String described as the tagged service account ID; `created_by_actor_id`, also a String; and `implicit`, a Boolean.

**5. Check the value of `implicit`.** Every service account has an implicit membership in the default workspace when no explicit membership exists, and `implicit` is true for that kind of membership. Its role is `workspace_user`, and it cannot be removed.